Live match commentary is the whole product for a small football app, and its Node.js backend tags every Claude API call so that logs can be traced later:

```js
const system = `Trace ${crypto.randomUUID()} at ${Date.now()}\n${styleGuide}`;
```

The long style guide never changes, yet it is billed in full on every call. Prompt caching on the Claude API is a prefix match on exact bytes, so one differing byte invalidates everything after it. A fresh ID or clock reading at the top makes each request unique, and the cache breaks silently.

The patterns to search for are `Date.now()`, `datetime.now()` or `time.time()` in the system prompt, and `crypto.randomUUID()`, `uuid4()` or request IDs early in the content. The developer should remove the trace line from the prompt, or move it after the last `cache_control` breakpoint, the marker that ends a cached prefix.